**A second running result after an omitted response**

A running result is a `tool_result` with `status: "running"`, used by async tools on the Claude Messages API. When another one is ready after Claude's response was left out of `messages`, the trailing `user` message decides its fate. If that message holds the call's first running result, the block stays untouched and the new output waits. If it holds a progress update (a later running result), one block with both outputs and the new `status` replaces it, or else the update's output is lost:

```json
{ "type": "tool_result", "tool_use_id": "toolu_03", "status": "running", "content": "Stage 1 passed. Stage 2 passed." }
```